The API has paused with a summary of a wedding-planning chat, yet the couple's newest question is unanswered. The developer needs to know the order in which to rebuild the history.

With threshold compaction (Messages API beta) and `"pause_after_compaction": True`, the new list opens with an assistant message containing only the `compaction` block, which holds the summary. The last three messages follow: the previous exchange and the current user message. Below, in the Python SDK, `preserved_messages` is `messages[-3:]` with `thinking` and `redacted_thinking` blocks removed and any emptied assistant turn dropped.

```python
messages = [
    {"role": "assistant", "content": [compaction_block]}
] + preserved_messages

response = client.beta.messages.create(
    betas=["compact-2026-01-12"],
    model="claude-opus-5-6",
    max_tokens=16000,
    messages=messages,
    context_management={"edits": [{"type": "compact_20260112"}]},
)
messages.append({"role": "assistant", "content": response.content})
```

The follow-up request still carries the edit. Rebuild only if the block's `content` is not `None`. With async tools, keep the original list if a call was still running or a kept `tool_result` answers an earlier call.